**Design note: a nightly job that syncs one tag onto Claude projects**

*Context.* A spreadsheet maps each of our Claude projects to an owning team. A nightly job writes that team into the `team` tag through the Claude Admin API's Update Project Tags endpoint, `POST /v1/organizations/apps/projects/{claude_project_id}/tags`. The Admin API for project tags is in beta for eligible Claude Enterprise organizations.

*Decision 1: send only the key we own.* The endpoint merges a request's changes into the tags that the project already has, and it keeps the values of keys the request doesn't name. The job sends `{"tags": {"team": "search"}}` and nothing more. It doesn't need to read other tags and send them back to preserve them.

*Decision 2: supply project IDs from our own records.* The project tags endpoints don't list projects, so the job can't use them to discover what to tag. The spreadsheet stores each `claude_project_id`. We treat the ID as an opaque string, which means storing and sending it as is, with no logic based on its format.

*Decision 3: review IDs of upgraded projects.* A tag set with an upgraded project's classic ID stays on the classic project and never reaches the upgraded one. A stale row in the spreadsheet would tag the wrong project, so a row's classic ID has to be replaced if the tag is meant for the upgraded project.

*Decision 4: retry on `503`.* That status leaves the outcome open, because the write may have applied. Repeating the request is safe, so the job retries rather than recording the project as unchanged.